**I'm new to building on language models. Did Anthropic give a reason for putting prompt evaluation tools into its Console? I assumed it was because good prompts are harder to write than they look.**

You assumed correctly. In its July 9, 2024 announcement of prompt evaluation in the Anthropic Console, Anthropic said that prompt quality significantly affects the results of AI-powered applications, but that crafting high-quality prompts is challenging. It named two requirements behind that difficulty: deep knowledge of the application's needs, and expertise with large language models. Anthropic said it had streamlined the process of producing prompts in order to speed up development and improve outcomes.